Streaming requests to the Claude API have three failure modes. In the first, the request fails before the stream starts, and the SDK gives the ordinary errors that are caught by error code, HTTP status or connection failure. In the second, the API sends an error event, an error message inside the running stream. In the third, the connection drops in mid-stream; no error event arrives, and the handler's connection-error branch might not catch it.